"AI capabilities and limitations" on Claude Academy is divided into six sections. Getting started has 3 lessons. Next Token Prediction, Knowledge, Working Memory and Steerability follow, with 2 lessons each. Putting it all together and next steps closes the course with 3 lessons. Each section pairs a short explanation with a hands-on exercise, so that learners feel where the edges of an AI system's abilities are instead of only reading about them.